**Q: Someone committed our Claude API key to a repo last week, again. Is there any way to authenticate that leaves nothing to commit?**

Yes, Workload Identity Federation (WIF). Your workload stops carrying a stored key and proves who it is with a short-lived OpenID Connect (OIDC) token issued by an identity provider you already operate: AWS IAM, Google Cloud, or any standards-compliant OIDC issuer. Anthropic validates that token and hands back a short-lived access token for the Claude API. No static secret exists to mint, keep in CI, rotate, or leak.

Federation is not a complete security solution by itself. It is only as strong as the identity provider that signs the token, so keep using that provider's controls, such as workload identity binding, conditional access, and audit logging.